A team lead at a logistics company sees that her long-running screen agents get slower and more expensive as sessions go on. She has one sprint for improvements and wants to know where it will count most.

Anthropic's May 2026 article "Best practices for computer and browser use with Claude" points to context management, the handling of the screenshots and history that pile up during a session. Anthropic found that it has more impact on long-running-agent cost and latency than almost any other optimization.

It has two goals. The first is keeping total tokens bounded. The second is keeping prompt caching effective, so the team doesn't repeatedly pay full price for the same prefix. Anthropic describes three layers that compose cleanly: placing cache breakpoints on content that will recur across turns, pruning old screenshots without breaking the cache, and summarizing history when pruning isn't enough.